A legal operations manager is sorting dozens of letters and wants each folder's name to say what the letter is, who received it and when. The `litigation-legal` plugin in Anthropic's claude-for-legal repository names demand-letter folders with a slug, a short identifier that follows this pattern:

```
[type]-[counterparty]-[yyyy-mm]
```

The README for `demand-letters/` gives five illustrative examples:

```
payment-acme-2026-04
ceasedesist-competitor-x-2026-04
breach-supplier-2026-04
separation-smith-2026-04
preservation-vendor-2026-04
```

The type comes first, and the examples use the prefixes `payment`, `ceasedesist`, `breach`, `separation` and `preservation`. The counterparty follows, then the year and month. Note that the cease-and-desist prefix is written as one word, `ceasedesist`. The same slug is what the manager's team passes to `/litigation-legal:demand-draft [slug]` when drafting the letter.